**Glossary: streaming event names in the Claude API**

When the Claude API streams a response, it sends the answer as a sequence of typed events. There are six event types, and the prefix of each name gives its scope. Names that start with `message_` concern the response as a whole. Names that start with `content_block_` concern one content block, which is a single piece of the response such as a passage of text or a `tool_use` request. The entries below are alphabetical.

`content_block_delta`: an incremental update to the block in progress. One is sent for each token or chunk, so a block grows through a run of these events.

`content_block_start`: the signal that a new block is beginning. It fires when a text or `tool_use` block starts, ahead of that block's deltas.

`content_block_stop`: the signal that a block has finished and its content is complete. Every block follows the order start, deltas, stop.

`message_delta`: an update at the level of the message. It holds `stop_reason`, which says why the response ended, and it holds usage, the token figures. Code that works with raw events looks here for both.

`message_start`: the opening event. It carries the message metadata and appears one time, at the beginning.

`message_stop`: the closing event. It marks the message as complete and appears one time, at the end.

Two pairs of names are easy to confuse. `content_block_stop` ends only one block, and another block can follow it, while `message_stop` ends the whole response. `content_block_delta` brings content, while `message_delta` brings the stop reason and usage.